**Zoom Meeting SDK, Linux, C++: how do I find out that authentication succeeded?**

Use an auth event listener. The Meeting SDK Linux reference in the partner-built Zoom plugin (anthropics/knowledge-work-plugins) defines `AuthServiceEventListener`, a class that implements `IAuthServiceEvent` from `auth_service_interface.h`. Its constructor stores a completion callback. The method `onAuthenticationReturn(AuthResult ret)` calls that callback when `ret == AUTHRET_SUCCESS` and the callback is set; any other result does nothing. Four more methods are overridden with empty bodies: `onLoginReturnWithReason`, `onLogout`, `onZoomIdentityExpired` and `onZoomAuthIdentityExpired`.

```cpp
#include "auth_service_interface.h"

class AuthServiceEventListener : public IAuthServiceEvent {
public:
    AuthServiceEventListener(void (*onComplete)()) 
        : onAuthComplete(onComplete) {}
    
    void onAuthenticationReturn(AuthResult ret) override {
        if (ret == AUTHRET_SUCCESS && onAuthComplete) {
            onAuthComplete();
        }
    }
    
    void onLoginReturnWithReason(LOGINSTATUS ret, IAccountInfo* info, LoginFailReason reason) override {}
    void onLogout() override {}
    void onZoomIdentityExpired() override {}
    void onZoomAuthIdentityExpired() override {}

private:
    void (*onAuthComplete)();
};
```